An agent's `effort` value in Claude Managed Agents (beta) is one of five levels: `low`, `medium`, `high`, `xhigh` or `max`. The field belongs to the object form of `model`, next to the model's `id`. It can be written as a plain string:

```json
{"id": "claude-opus-5-6", "effort": "high"}
```

An object such as `{"type": "high"}` is accepted in place of the string and expresses the same level.